Priya's deployment bot has moved from the mobile team to the data team. She needs to see which team spaces its identity currently belongs to, put it into the new one and take it out of the old one, all from the Rust admin tool she maintains.

The Anthropic Rust SDK handles a service account's workspace memberships with the beta resource `client.beta().organization().service_accounts().workspaces()`. `list(WorkspaceListParams)` sends a GET to `/v1/organizations/service_accounts/{service_account_id}/workspaces` and returns `Page<BetaServiceAccountWorkspaceMember>`. `add(WorkspaceAddParams)` sends a POST to that same path and returns one `BetaServiceAccountWorkspaceMember`. `remove(WorkspaceRemoveParams)` calls `DELETE /v1/organizations/service_accounts/{service_account_id}/workspaces/{workspace_id}` and returns `WorkspaceRemoveResponse`.

```rust
// add_params: WorkspaceAddParams
client.beta().organization().service_accounts().workspaces().add(add_params).await;

// remove_params: WorkspaceRemoveParams
client.beta().organization().service_accounts().workspaces().remove(remove_params).await;
```